Without one standard, teams end up using different methods. To avoid that during a wider rollout, three things stay common to every team: the format of the intent (which states what to build), the review policy and the approval gates. Teams remain free to pick their own way of working within them and to suggest revisions. Setups kept privately on laptops should become shared skills, plugins and managed settings so the lessons reach the entire company. This guidance is from Anthropic's "The path to an AI-native SDLC".